**The reminder example in the Claude with Google Cloud's Vertex AI course**

The Claude Academy course on Claude with Google Cloud's Vertex AI teaches tool use by building a reminder example with three tools, each a Python function that Claude can call. One tool gets the current date and time, since Claude needs to know it. A second adds a duration to a date, because the course notes that Claude isn't perfect at date-time addition. The third sets a reminder, giving the application a way to perform that action. The course starts with the current date/time tool.